No matter how often Kwame runs `composer update`, the Anthropic library in his PHP invoicing app stays below version 1. The app has Claude write polite payment reminders for freelancers, and he wants it on the newer API version.

The command is doing what it is meant to do: `composer update` on its own stays within the version constraint that the project already has. The release he needs is `anthropic-ai/sdk` 1.0.0, the first PHP SDK version to use Claude API version `2026-10-21`. He gets it by requiring the package again:

```bash
composer require "anthropic-ai/sdk"
```

That upgrades the package to 1.0.0. Since an Anthropic SDK uses the API version that was current when its major version was released, his requests now go out as `2026-10-21`, so he ships the upgrade together with his breaking-change fixes and tests first.